When a Zoom Meeting SDK Web app is delivered through AWS CloudFront, it needs `Cross-Origin-Opener-Policy: same-origin` and `Cross-Origin-Embedder-Policy: require-corp` to become cross-origin isolated and use SharedArrayBuffer, JavaScript's shared-memory API. Per the partner-built Zoom plugin in Anthropic's knowledge-work-plugins repository, the developer builds a custom policy holding both headers under CloudFront > Policies > Response headers and then attaches it to the distribution. The CloudFront feature involved is the Response Headers Policy.